A property management company labels its maintenance-request agents with small tags such as a team name. After a reorganization, a developer needs to drop an outdated tag. She resends the tags without the old one, but it is still there on the next read.

Claude Managed Agents (beta) stores such labels in an agent's `metadata`, and updates merge it key by key. A key that she provides is added or updated. A key that she omits is preserved, which explains why the old tag lingered. Deleting a key takes an explicit `null` as its value. In Python, this removes `team` and leaves all other keys as they were:

```python
client.beta.agents.update(
    agent.id,
    metadata={"team": None},
)
```

Adding a tag is just as narrow: she sends only the new key, with no need to read and resend the others.